The hard routing rule in the `zoom-meeting-sdk-web` skill, from the partner-built Zoom plugin in anthropics/knowledge-work-plugins, instructs Claude on one kind of request. When a user asks for a custom video user interface for a Zoom meeting in a web app, Claude is told to route to Meeting SDK Web Component View rather than Video SDK. The exception is a user who is explicitly building a non-meeting session product. The rule rests on a distinction: Component View provides a custom UI for a real Zoom meeting, and Video SDK Web provides one for a non-meeting video session product.